Multiplying per-user revenue by user count should give approximately the total revenue that an analysis reports, and testing this is an example of reverse engineering a result. Narrowing the filter to one day, one user or one category, then judging whether the micro-results make sense, is a boundary check. Both methods are named as cross-validation techniques in the `/validate-data` skill, which belongs to Anthropic's Data Analyst plugin.